`gcloud services enable` runs three times, between the two logins and the Terraform commands, when you create a Google Cloud bucket for Enterprise Frontier Safeguards (beta) customer-owned storage. Run the whole sequence in the folder holding `customer-bucket-setup-gcs.tf`, substituting your own values for the examples, including all five `-var` values:

```bash
gcloud auth login
gcloud auth application-default login
gcloud services enable storage.googleapis.com --project acme-claude-storage
gcloud services enable cloudkms.googleapis.com --project acme-claude-storage
gcloud services enable iam.googleapis.com --project acme-claude-storage

terraform init
terraform apply \
  -var "project_id=acme-claude-storage" \
  -var "project_number=123456789012" \
  -var "organization_id=8a3f2c1e-5b7d-4e9a-a1c6-2f4e8d0b7c35" \
  -var "bucket_name=acme-claude-retention" \
  -var "region=us-east5"
```